"Show me your work" became one painting contractor's request to Claude after he noticed, on an early bid, that it had applied a floor-area multiplier rather than real wall measurements. He uses Claude for bid preparation, having it go through PDF blueprints one floor at a time. Anthropic's Lina Ochman, writing about the Claude SMB Tour on September 10, 2026, identifies him as Tony Severino, who has run his Chicago-area firm since 1984.